Anthropic's transfer restrictions are provisions in the company's bylaws that limit how its stock can change hands. They apply to both preferred stock and common stock. Under these restrictions, a sale or transfer of Anthropic stock, or of any interest in Anthropic stock, is void if Anthropic's Board of Directors has not approved it. Anthropic will not recognize such an unapproved transaction on its books and records.